A failed Set Up Slack Channel request doesn't prove that the channel stayed unconfigured. In the Claude Tag API, a beta for Claude Enterprise organizations only, two failure statuses can follow a setup that took place. On `409`, the API tells you so by returning the error code `slack_channel_set_up_settings_conflict`. On `503`, a setup request gets no error code at all, and nothing in the response says whether the setup was stored, so the channel might already be set up.